Nadia, a platform administrator, pushes a central configuration that sends sandboxed commands' traffic through the company's own proxy. Developers report that it hasn't taken effect yet and that Claude Code is asking them to accept something first.

This is how Claude Code treats sensitive server-managed settings. Version 2.1.251 (August 28, 2026) made them require approval before they apply when they do any of four things: terminate sandbox TLS, route sandbox traffic through your own proxy, inject credentials, or weaken sandbox isolation. Nadia's proxy setting is the second kind, so it waits until it is approved in the managed settings approval dialog.

The dialog also became shorter in that release: it listed only the settings that changed since the last approval. Nadia tells her team to expect the dialog, check that it shows the proxy change, and approve it.